The 2026 State of AI Agents Report's survey data pointed to three primary challenges in scaling AI agents. Integration with existing systems came first at 46%, followed by data access and quality at 42% and change management needs at 39%. Anthropic ran the survey of over 500 technical leaders with the research firm Material and published these figures on December 9, 2025.